A developer on a hotel-booking chatbot obtains an access token with the `org:admin` scope to read her Claude Console organization's spending. She exports it, runs her reporting script, and finds that the token isn't the credential being used. Her shell still holds the chatbot's key.

The script calls the beta Usage and Cost Analytics API through the SDK. When both `ANTHROPIC_API_KEY` and `ANTHROPIC_AUTH_TOKEN` are set, the SDK and the `ant` CLI use the key. To authenticate with the token, she sets `ANTHROPIC_AUTH_TOKEN` and unsets `ANTHROPIC_API_KEY`.

For a direct HTTP request, the token goes in an `authorization: Bearer` header, which takes the place of the `x-api-key` header. Such a request also needs the `anthropic-beta: analytics-usage-cost-2026-08-24` header and an `anthropic-version` header, which the SDK and CLI would otherwise add.